A network engineer, Fatoumata, is drawing up the traffic plan for Claude's Slack sessions, which her company runs in a self-hosted environment. She has heard colleagues say that Anthropic operates the proxy, and she can't tell whether her team has anything to run for outbound requests.

Two similarly named components exist in Claude Tag, the second generation of the Claude app in Slack, and they are separate. Agent Proxy is the one Anthropic runs, and it serves Anthropic-hosted environments, where an environment is the sandboxed compute configuration a session runs in. A self-hosted Agent Proxy is a proxy that you run in your own network, and it carries the outbound traffic of sessions in a self-hosted environment. Her colleagues were describing the first. Since Fatoumata's sessions are self-hosted, the component relevant to her plan is the self-hosted Agent Proxy, operated inside her company's network.